A platform engineer works in a monorepo with a huge number of files. His TypeScript Agent SDK agent needs to locate every test file before planning a migration, and he has been pasting a hand-generated directory listing into the prompt.

The built-in `Glob` tool makes the listing unnecessary. It does fast file pattern matching and works with a codebase of any size. Its input type is `GlobInput`, which has one required string, `pattern`, and one optional string, `path`.

```typescript
type GlobInput = {
  pattern: string;
  path?: string;
};
```

A call looking for TypeScript test files in one package could carry this input:

```json
{ "pattern": "**/*.test.ts", "path": "packages/billing" }
```

`Glob` matches files by pattern. For regex search, the SDK has a separate tool, `Grep`, which is built on ripgrep.